**Which model does the actual writing when Claude's advisor tool is on?**

*My mental picture is that the smart model drives and farms out chores to the cheap one. Correct?*

It's the reverse. With the advisor tool (beta) on Claude Platform, the faster, lower-cost model is in charge of the task. It is called the executor, and it produces most of the tokens. The higher-intelligence model is called the advisor. It acts as a consultant that the executor calls in the middle of generation: it reads the conversation and returns strategic guidance, either a plan or a course correction. The executor then picks the task back up. In a pairing of `claude-sonnet-5` with `claude-opus-5-6`, for example, Sonnet is the executor and Opus is the advisor.